Two runs of an astronomy club's telescope-image cataloguer gave different results, and the volunteer developer can't remember which setup each used: which sandbox template, which agent settings, which folder of photos.

In Claude Managed Agents, a session is a running agent instance inside an environment, which is the template for provisioning the container where tools execute. The session object records all three things:

- `environment_id` (string) identifies the environment.
- `agent` (object) holds the agent configuration.
- `resources` (array) lists the attached files, repos and memory stores.

Fetching each session by ID with the `ant` CLI returns these fields:

```sh
ant beta:sessions retrieve --session-id "$SID"
```

Comparing the two outputs shows whether the runs differed in environment, agent configuration or attached material.